**With a cache breakpoint on the latest turn, am I paying Claude's cache write premium on the entire conversation every time?**

Not when caching is healthy. On the Claude API, a prompt cache write bills only the delta past the highest cache hit, meaning the tokens after the furthest point that was read from cache. A breakpoint is the `cache_control` position up to which the prompt is cached, and earlier ones remain valid read points as the conversation grows.

In a steady multi-turn loop, each request should therefore read everything accumulated so far and write only what the last turn added. You can see this in the response `usage`: the older history lands in `cache_read_input_tokens`, and only the new portion appears in `cache_creation_input_tokens`.